**App approval doesn't settle the connectors you attached**

Anthropic can say yes to a sign-in-with-Claude OAuth app (beta) and still not approve a connector in the same review, so look at every connector's status individually. That applies when you attach connectors after the app's review has begun, instead of at publish time. To attach them then, go to your default workspace in the Claude Console, open the app's **Settings** tab, and look under **Connectors** for a control that might be available: **Submit for review**.